A loader at a freight insurance broker copies connector statistics into a warehouse each night. On a re-pull of late November 2026, rows that held `null` now hold numbers, and the loader's duplicate check rejects them as corrupt.

The new rows come from a fix in the Get Connector Usage endpoint of the Claude Enterprise Analytics API, reported November 23, 2026. In chats reached by the session counting change (the November 20, 2026 rule for when a Chat and Cowork unified chat counts as a session), `individual_auth_distinct_user_count` and `managed_auth_distinct_user_count` left out users who used a connector. For most organizations, the counts then included most of those users, so they can be higher or replace a `null`.

The loader should overwrite rows for November 19, 2026 (UTC) and later. Earlier days were not recounted.